**What's the rule for which user messages reset a task budget and which don't?**

Check for `tool_result` blocks. Under the Claude API's task budgets beta (header `task-budgets-2026-03-13`), a user message containing them continues the current turn and its budget, because your client is resolving tool calls from that turn. Extra text alongside changes nothing, so this message stays in the same turn:

```json
{
  "role": "user",
  "content": [
    { "type": "tool_result", "tool_use_id": "toolu_01", "content": "<npm audit output>" },
    { "type": "text", "text": "Also check the Dockerfile." }
  ]
}
```

A user message with no tool results opens a new turn with a fresh budget. One caveat applies today: the countdown still counts the history of earlier turns for as long as that history is in the context.